A team in Tokyo runs a vending-machine maintenance assistant on the Claude API. Their homemade report works out price per token from the organization's spend and token totals, cutting the period at local midnight and running it up to the present minute.

Both boundaries need changing. When rates are derived from the Usage and Cost Analytics API, by dividing `GET /v1/organizations/analytics/cost` amounts (in cents) by the matching counts from `GET /v1/organizations/analytics/usage`, the two reads cover the same range under two rules:

- `starting_at` and `ending_at` both fall on UTC midnights.
- `ending_at` is at or before the earlier of the `data_refreshed_at` values the two endpoints have returned.

In practice, the report takes `data_refreshed_at` from each endpoint, keeps the earlier one, steps back to a UTC midnight no later than that moment, and sends it as `ending_at` on both requests.